**How to render eval data that has its own layout as a hillclimb report**

The hillclimb report tooling separates reading data from displaying it. An adapter produces a state dictionary following hillclimb state schema v2, and the renderer turns that state into `report.html`. When results are not arranged like `.claude/hillclimb/<flow>/`, a custom adapter bridges the gap.

1. **Write a loading function.** The whole adapter contract is `adapter.load(path) -> dict`. The function may read whatever files or records exist, since the renderer does not care about the data's origin.

2. **Return the schema's shape.** The dict needs `metrics`, `variants` and `examples`, which are the required top-level fields.

3. **Put scores on the rows.** Each example's `results` maps a variant id to a list of rep results, each with `scores`. The UI derives all its aggregates from `examples[].results` when it renders, which keeps the `% (n/N)` label consistent with the visible rows even when a split or tag filter is active. Precomputing those percentages is unnecessary.

4. **Reserve `variants[].metrics` for numbers with no rows.** A `train_score` read from `summary.json` is the typical case. A metric that also appears in any example's `scores` has its per-variant value disregarded.

5. **Describe split-level scores with `SplitScore`.** The shape is:

```ts
{
  score:  number,
  ci_lo?: number,
  ci_hi?: number,
  n?:     number,
  significant?: boolean,
}
```

A bare `score` is valid. When `significant`, which is judged versus the baseline, is false, the report shows the score in grey with a "within noise" badge.

6. **Call the renderer.** Pass the dict to `render.render(state)` directly. The script `build-report.mjs` has the one-line call to copy.